**Which admin tasks still needed curl, and how the rest authenticate**

A developer pulling usage or cost reports still had to use curl when the Admin API reached the `ant` CLI and SDKs on August 26, 2026. The Claude Enterprise endpoints for user management and analytics were left out of that release too. For the admin operations that the CLI and SDKs do cover, either of two credentials works. An `org:admin` OAuth token is picked up from `ANTHROPIC_AUTH_TOKEN`, while an Admin API key is picked up from `ANTHROPIC_API_KEY`.

```bash
export ANTHROPIC_AUTH_TOKEN="<org:admin OAuth token>"
```